BlockchainQuery, a blockchain data plugin in the Claude marketplace, is provided as a free public good by the Pocket Network Foundation. Using it requires neither API keys nor authentication. Its marketplace listing says so twice: the summary ends with "No API key required," and the longer description states that queries across 60+ networks run "all without API keys or authentication."